At a publishing house, editors let Claude revise manuscript files, and the IT lead, Helen, wants them to confirm before Claude touches a final draft. Some editors see a confirmation box, while others report that the edit simply fails.

Helen uses a `PreToolUse` hook in Claude Desktop on 3P (third-party), a check on a tool call, and it returns `ask` for Claude's file tools. The app version explains the difference. In Claude Desktop 20.10192.0 or later, when the hook returns `ask` for one of Claude's file tools in the Claude tab, the user gets an approval prompt that carries the hook's reason. Earlier versions refuse the step without asking the user.

Updating the older machines gives every editor the prompt. One exception remains: when a scheduled task runs at its scheduled time, Claude Desktop still refuses the step.